**How a beta name gets from SDK code into the HTTP request**

The Claude API learns which experimental features a request wants from the `anthropic-beta` header, yet SDK code never has to set that header by hand. The Claude client SDK builds and sends it once the beta name is passed in. A Java developer passes the name with `.addBeta()`, a Rust developer with `.add_beta()`, and a C# or Go developer through `Betas`. The general name for this input, and the one Python code uses, is the `betas` parameter.